**Q: Which Console screen handles the federation side of MCP tunnels? I need to add our GitHub Actions issuer and later grab the rule's ID.**

Both tasks are on the **Workload identity** page in the Claude Console, at `platform.claude.com/keys/workload-identity`.

Use the **Issuers** tab to register an OIDC issuer for GitHub Actions if your organization doesn't have one. Programmatic access for MCP tunnels (research preview on Claude Platform) needs a registered issuer for the identity provider that your tunnel stack presents tokens from.

Use the **Rules** tab, `platform.claude.com/keys/workload-identity?tab=rules`, to find the federation rule ID, which has the form `fdrl_...`. A federation rule is an org-level object and is not stored on the tunnel, which is why you look it up here instead of on the tunnel's detail page.